**My tracing backend only accepts so much data per span. Can I cap what the Claude API puts in each one?**

Use **Maximum content size in MB** on your OpenTelemetry destination, the Claude Console configuration that sends Claude API spans to your observability platform. This optional setting sets the most content that the API sends in each span. You'll find it under **Advanced** in the **Traces** section when **Span content** is set to **Full content**.

The Console fills in a value based on the **Provider** you selected. Change that number to fit what your observability platform accepts. Leaving the field empty makes the API send as much content as it allows.